**Q: Claude only has to read a long blog post in the browser my app controls. Is there something simpler than handing over the whole element tree?**

`get_page_text` fits that case. It is a member of the browser use tool, `browser_toolset_20260801` on the Claude API, and its only input is an optional `tab_id` that defaults to the active tab. Your application answers with the page's visible text as plain text, giving priority to the main article content. That makes it a good match for articles, documentation, and other text-heavy pages.

The element tree comes from a different member, `read_page`, which returns the accessibility tree with reference tags like `[ref_2]` on each element.